More than one person can manage a family's iPhones in Tinyphone: a second parent, a grandparent or a sitter may help. Questions about the roles these people hold, and about inviting someone, fall under one skill in Tinyphone's Claude marketplace plugin, `tinyphone-family-members`. The plugin's listing also says that Claude asks the user before it invites someone.